**Q: What does Zoom's `chat:read` give me?**

Seven APIs, according to the classic OAuth scopes reference in the Zoom plugin of Anthropic's knowledge-work-plugins repository. The scope, a permission that a Zoom app requests through OAuth, is described as "View Chat Message Info". Four of its APIs concern shared spaces: List shared spaces, Get a shared space, List shared space members and List shared space channels. The remaining three are List custom emojis, List pinned history messages of channel and Get file info. Nothing listed under `chat:read` creates, changes or deletes anything; APIs such as Create a shared space appear under `chat:write` and `chat:write:admin` instead.